`claude plugin enable`, the Claude Code shell command that also enables a plugin's declared dependencies, fails if one of those dependencies is set to `false` at a scope with higher precedence than the target scope. A scope is the settings file written to: `user`, `project`, or `local`. There are two fixes. Enable the dependency at the higher-precedence scope, or pass `--scope` so that the command writes there. For a dependency switched off at local scope:

```bash
claude plugin enable formatter --scope local
```